A tutoring company embeds Zoom sessions in its own app. Tutors have to open each session and pupils have to enter it, and the engineer wiring this up needs a way to tell the embedded meeting which of the two a person is doing.

That is the job of `role`, one of the values that Zoom Meeting SDK integrations generally use. According to the REST API skill in the Zoom plugin, a partner-built Claude plugin in Anthropic's knowledge-work-plugins repository, `role` is 0 to join a meeting and 1 to start it.

The engineer therefore uses 1 for a tutor who starts the session and 0 for a pupil who joins it. The `role` value is used together with the other inputs that the skill lists: the `meetingNumber`, a Meeting SDK signature generated server-side, and the passcode if one is required.